# Worked example: which requests prompt in Claude for Outlook

An associate opens a thread about a deal with Fernwood in Outlook and works through it with Claude for Outlook, the add-in for the inbox and calendar. The "Always allow mailbox search" switch starts off.

**Summarizing the thread.** Claude reads the open conversation without asking. Neither it nor the emails the associate selects in Outlook count toward any listing limit.

**Reading recent mail.** Suppose Claude lists 20 emails from Dana in one step and the 15 newest emails in a folder in another. A step is one piece of code that Claude runs, and each one stayed within 25 emails, so 35 were listed with no prompt. Opening emails already found needs no approval either. Listing more than 25 in a single step would have triggered a request.

**"When did we last discuss the cap with Fernwood?"** Searching by keyword or date through the add-in's own access needs approval, so a card appears.

**Stopping the prompts.** The associate selects "Always allow mailbox search" on the card, which turns on the matching Settings switch for this device. From then on, with a message from Dana open, Claude also reads the subject, sender, date, and a short preview of as many as five emails that involve or mention Dana. On a message the associate sent, the person is instead the first recipient other than the associate. Switching it off in Settings stops the lookups and restores the prompts.

**Moving to other apps.** The add-in shares context with Claude for Excel, PowerPoint, and Word. In the same conversation, the attached letter of intent opens in Word with the thread loaded as context, and figures from an email go into an open Excel model without copying.